**Q: Paused turn on the Claude API, Python SDK. How do I continue it?**

A response with `stop_reason: "pause_turn"` means that the server-side loop for tools such as code execution or web search hit its iteration limit. Add that response to `messages` as a new assistant message, with its content unchanged, and then make another request:

```python
messages.append({"role": "assistant", "content": response.content})
response = client.messages.create(
    model="claude-opus-5-6", max_tokens=16000, messages=messages, tools=tools
)
```

The server picks up where it left off. Pass `response.content` whole, without editing it or extracting only the text. If a response has already included a `container`, also pass the last `container.id` as `container` on this request.